**How to limit Claude to one tool call per response (Claude API, Python SDK)**

Parallel tool use, where Claude requests several tools in a single response, is on by default in the Claude API. Follow these steps to switch it off while leaving Claude free to reply without a tool.

1. Start from an ordinary tool use request with `model`, `max_tokens`, `tools` and `messages`.
2. Add a `tool_choice` object, the request setting whose `type` governs how Claude selects tools. Use the type `auto`, which is the default.
3. Put `disable_parallel_tool_use` inside that object and set it to true. The flag is not a top-level request parameter.

```python
client = Anthropic()

response = client.messages.create(
    model="claude-opus-5-6",
    max_tokens=1024,
    tools=[{
        "name": "get_weather",
        "description": "Get the current weather in a given location",
        "input_schema": {
            "type": "object",
            "properties": {"location": {"type": "string"}},
            "required": ["location"],
        },
    }],
    tool_choice={"type": "auto", "disable_parallel_tool_use": True},
    messages=[{"role": "user",
               "content": "What is the weather in San Francisco and New York?"}],
)
print(response.content)
```

The `tool_choice` argument is the only difference from a standard request. With it, Claude Opus 5.6 (`claude-opus-5-6`) calls at most one tool in each response, even for this two-city question. Zero calls remains possible, so your code should handle a plain text answer as well as a single `tool_use` block.

The flag's effect depends on the `tool_choice` type, so keep the type at `auto` if "at most one" is the behavior you want. In other SDK languages the spelling changes: Java and PHP use `disableParallelToolUse`, while C# and Go use `DisableParallelToolUse`.